The access report that a consulting firm's office manager received was full of codes beginning `rbac_role_`, and she could not tell which code meant which team's role. The developer who built it had used List Connector RBAC Roles (`GET /v1/organizations/connectors/{connector_id}/rbac_roles`), which reports what each role-based access control role grants for one Claude Connector. Its entries identify a role only by `rbac_role_id` and carry no name. To label the rows, the developer should read each role's `display_name` from the Get RBAC Role endpoint. That endpoint needs its own scopes, so the key behind the report must be checked for them. The connector listing itself is in the beta Connectors API, requires `anthropic-beta: ce-connectors-2026-09-16`, and is for Claude Enterprise organizations only, excluding Claude Console and HIPAA-readiness-enabled organizations.